**Q: Finance wants the line items for prompt caching on Claude Sonnet 4.6. What categories should I list?**

Besides base input and output, Claude's prompt caching has three per-million-token (MTok) prices. Cache writes with a 5-minute lifetime cost 1.25 times the base input price, writes with a 1-hour lifetime cost 2 times base input, and cache hits and refreshes use a multiplier that differs by model. For Claude Sonnet 4.6:

| Item | Price per MTok |
| --- | --- |
| Base input | $3 |
| 5-minute cache writes | $3.75 |
| 1-hour cache writes | $6 |
| Cache hits and refreshes | $0.30 |
| Output | $15 |

Sonnet 4.6's hit price works out to 0.1x base input. Don't carry that ratio over to every model, since some use 0.05x or 0.025x.